Detection skills are an open standard introduced by the cyber defense company Vega and built on Anthropic's Agent Skills format. They let cyber defense engineers codify how to triage, investigate and optimize a detection. The instructions are written when the detection is authored and then applied to every alert. Vega released the standard at detectionskills.io, so security teams across platforms can encode their judgment and share it with the community.